Tool functions run by the Anthropic SDK's tool runner can't return a running result, the `tool_result` with `status: "running"` that makes a call async. The runner has a second gap: when Claude calls the `wait` tool, the runner treats it as unknown and answers with an error like this one.

```
Error: Tool 'wait' not found
```

Because of both gaps, the tool runner doesn't support async tools (Claude Opus 4.8 and newer). An application that wants them writes its own tool loop and calls the Messages API directly.